Dumping the JSON that arrived on her script's standard input, a developer at a video-captioning startup found a session ID but no trace of the transcript path she had attached when creating the session. Her setup uses Claude Managed Agents (beta) with a self-hosted environment, where `ant beta:worker poll --on-work` claims work from the queue and calls her script to launch a sandbox.

That JSON is the work item, the record of one claimed session. A work item carries the session ID but leaves out the session's `metadata`. To read the metadata, a spawn script or `--on-work` handler makes one more request:

```
GET /v1/sessions/{session_id}
```

She fills in the ID from the work item, reads `metadata` from the returned session, and downloads the transcript into the working directory before any tool runs.